**Q: Do I have to hardcode the environment ID and key in my launcher script too, or is configuring them once on the worker machine enough?**

Once is enough for the script to see them. On a self-hosted Claude Managed Agents (beta) worker host, you set `ANTHROPIC_ENVIRONMENT_ID`, the environment whose queue the worker serves, and `ANTHROPIC_ENVIRONMENT_KEY`, which authenticates the worker to that queue. The poller, `ant beta:worker poll`, passes both on to the `--on-work` script that it calls for each claimed work item.

```bash
export ANTHROPIC_ENVIRONMENT_ID="<environment id>"
export ANTHROPIC_ENVIRONMENT_KEY="<environment key>"
ant beta:worker poll --on-work ./launcher.sh
```

The `ant` CLI flags `--environment-id` and `--environment-key` supply the same values. `ANTHROPIC_WORK_SECRET` is different: the poller doesn't set it, so you forward it yourself.